Data that Claude retrieves from resources such as UniProt, PubMed, or ClinVar through its scientific tools desktop extension comes from third parties, who keep the copyrights and intellectual property rights. Whether those resources are accurate, complete, or stay available is not something the platform in the middle takes responsibility for. That disclaimer comes from ToolUniverse, which describes its role as integration only and is offered in the Claude Desktop App.